Next quarter's forecast for a robotics team's agent, which writes control scripts and researches parts on Claude Fable 5.1, already books a saving from moving to Claude Fable 5.2. Nobody has run a comparison.

A newer Claude model does not always lower the bill. On a coding benchmark, Claude Fable 5.2 at its default effort cost more per solved task than Claude Fable 5.1. On one research benchmark it cost less per task but scored lower. This agent does both kinds of work, so either result could show up.

The forecast should wait for a measurement on the team's own workload. Run both models against the eval and compare pass rate and cost per completed task together. Sweep effort downward from the Claude Fable 5.2 default too, because in Anthropic's published runs the cheapest upgrade was often the new model at a lower effort setting.